At a logistics company, Sam uses Claude Code in a self-hosted environment and wants to try a risky change in a second repository using a worktree, a separate git checkout. The attempt fails, with the repository's location in place of `<path>`:

```
No worktree was made or entered, because this session didn't start with the repository at <path>
```

In a self-hosted environment, Sam has two routes. To work without a worktree, he asks Claude to `cd` to the repository. To work in a worktree, he asks Claude to run `git worktree add` and then `cd` to the new worktree. Since he wants the change kept in its own checkout, he picks the second: "Run `git worktree add` for that repository, then `cd` to the new worktree."